The image pruner in Anthropic's computer-use-best-practices demo (anthropics/claude-quickstarts), which limits the screenshots kept in the conversation, also enforces a size threshold on two providers. Vertex and Bedrock impose a request-body size cap that the first-party API does not. The demo uses a conservative limit of 18 MB on Vertex and 11 MB on Bedrock. If the serialized message list exceeds it, the pruner force-prunes to `cfg.image_prune_min` images and resets the interval cycle so subsequent turns start small.